**`name` and `description` in a Claude Agent SDK output style file**

`name` and `description` are the two fields in the simple frontmatter of an output style file, the markdown file that defines how a Claude Agent SDK agent writes for one audience. The `name` field carries a strict rule: its value has to match the name of the file exactly, and the comparison is case sensitive. Such files are kept in `.claude/output-styles/` within the agent's working directory, one file for each style.